Checking a component change in the anthropics/commerce-agents example web apps requires no running API and no key. Each app can render all of its components from fixtures kept in `lib/showcase-fixtures.ts`, and the examples README recommends looking at that view whenever a component is being changed. For the storefront, `run_demo.py` prints the address once the demo has come up. The page is served at `/showcase` in all eight apps.